`DISABLE_COMPACT`, when placed in a Claude Code settings file or set through a mod's `$.env.set`, can only turn compaction off and cannot turn it back on, as of Claude Code 2.1.311. Compaction replaces the conversation with a summary, and the same release improved it: when the model's reply has no summary in it, Claude Code usually asks for the summary once more before it replaces the conversation.